**Q: I assumed giving a Claude Agent SDK agent memory just meant adding a "save memory" tool. Why does Anthropic's workshop demo add a hook as well?**

A tool covers half the job. In the guided demo of the Agent SDK workshop (Python), memory needs both pieces. The tool, which the model calls by choice, lets the agent decide what is worth remembering: it calls `save_memory(category, note)` when you express a preference. The hook, a callback the SDK fires on a lifecycle event, gets the remembered context injected automatically.

```python
mcp_servers["memory"] = make_memory_server()
allowed_tools.extend(["mcp__memory__save_memory", "mcp__memory__list_memories"])

hooks = {"UserPromptSubmit": [memory_hook]}
```

Before each user message goes to the model, that hook reads `memory_store.json` and supplies the saved notes, so you don't have to repeat your preferences in a new session.